# How to sign in to Microsoft 365 with the Windows work account in Claude Desktop on 3P

On Windows, Claude Desktop on 3P (third-party deployments) can connect Microsoft 365 with the work account that is already signed in to Windows, skipping the account picker.

1. **Choose a broker mode.** `microsoftAuthBroker` (since 1.19367.0) decides how sign-in happens. `auto`, the default, uses the OS identity broker and otherwise the browser. `disabled` uses only the browser, and `required` fails without the broker. The broker is Web Account Manager on Windows and the Company Portal SSO extension on macOS. Linux has none, so `required` is unsupported there. This procedure needs any value except `disabled`.
2. **Update devices before picking `required`.** That mode keeps the refresh token held by the broker, but an older app version reads `required` as `disabled` and signs in through the browser.
3. **Check the tenant.** In `managedMcpServers`, the `tenantId` of the `microsoft365` entry must be a tenant GUID. The values `common`, `organizations` and `consumers` do not qualify.
4. **Turn the feature on.** Set `microsoftAuthDefaultAccount` (since 2.26454.0) to `enabled`. Its default, `disabled`, shows the picker.

```json
{
  "microsoftAuthBroker": "auto",
  "microsoftAuthDefaultAccount": "enabled"
}
```

Some users will still see the picker, for example after a failed silent sign-in or with a guest or personal account. It also appears for anyone who has disconnected Microsoft 365 on the device. Switching the key back to `disabled` later signs nobody out.